**Worked example: reading a sparse generated-file metadata response**

In the Claude Compliance API, a request for the metadata of a file that the assistant created via tool use returns a `GeneratedFileRetrieveResponse`. The illustrative response below has a made-up filename and a null in every field that permits one.

```json
{
  "id": "claude_gen_file_abc123",
  "claude_chat_id": null,
  "created_at": null,
  "filename": "report.csv",
  "md5": null,
  "mime_type": null,
  "size_bytes": null
}
```

This object fits the schema. Of the seven fields, only `id` and `filename` (the display name) are always strings. The five nulls each have a defined meaning.

The null in `claude_chat_id` says that no chat is recorded for the file. A string there would identify the chat the file belongs to, or one of the chats when several use the file. With such a value set, the originating message could be located by fetching `/v1/compliance/apps/chats/{claude_chat_id}/messages` and matching on `generated_files[].id`. In this example there is no chat ID to place in that path.

A null `md5` means that no stored hash is available. When present, the value is the stored file's MD5 in lowercase hex. Separately, the sibling `/content` download endpoint sets a `Content-MD5` header, which is base64 per RFC 1864 and is computed over the exact served bytes.

The last three nulls belong to fields that are filled in only when the information is available. `created_at` would hold the file creation timestamp as a date-time string, `mime_type` would hold the MIME type of the stored file, and `size_bytes` would hold the stored file's size as a number of bytes.